**`available` resumption token**

A `resumption` object of `type: "available"` in the beta Claude Messages API holds an opaque `token` that continues a stopped turn. Send the request again with the response's content at the end of `messages` in an `assistant` message, and set `resumption` with the token:

```json
"resumption": {"type": "enabled", "token": "..."}
```

Store the token and return it unchanged within 24 hours. It can be far larger than the rest of the response, and both its size and its encoding can change.